A developer who wants to scaffold a new AI agent on Amazon Bedrock AgentCore, with Strands or with LangGraph, can find skills for that step in the Claude plugin marketplace. The listing describes them as "Skills for scaffolding agents with Amazon Bedrock AgentCore (Strands, LangGraph)". They belong to AWS Agents, a plugin whose wider scope is the building, deployment and operation of agents on AWS.